A genealogy service builds all its Claude requests in one shared function. On direct calls to Claude Fable 5.2, that function names a backup model for declined questions. Now the company plans to route traffic through several cloud providers and to process archives in overnight bulk jobs.

The backup comes from the Claude API's beta `fallbacks` parameter, which re-runs a request that Claude Fable 5.2 declines on another model in the same call. It does not travel everywhere:

- The Batches API rejects it.
- Amazon Bedrock, Vertex AI and Microsoft Foundry don't offer it.
- It is not listed for Claude Platform on AWS, so the team shouldn't count on it there.

The shared function should add `"fallbacks": [{"model": "claude-opus-4-8"}]` and `anthropic-beta: server-side-fallback-2026-07-01` only for direct Messages API calls. Without the parameter, a declined request simply stops with `stop_reason: "refusal"`.